A beekeeping-supplies shop keeps the test questions for its Claude API product advisor in a shared spreadsheet, while the scoring script lives in a separate repository that anyone can edit. The developer wants this quarter's score to be comparable with last quarter's.

For an eval (an automated test of the app's model outputs) to stay reproducible over time, three things must hold. Its dependencies are pinned. Its environment is specified. Its case set and its grader, the function that turns an output into a score, are versioned together as one unit, so a single version identifies both the questions and the scoring rules.

The split setup lets the grader drift unnoticed, and that matters because scores from before and after a grader change are not comparable. If the script was edited between quarters, the two numbers cannot be read as progress or decline.